**Zoom Scribe fast mode and batch mode**

Fast mode and batch mode are two ways of running Zoom Scribe transcription, compared in the Scribe runbook of the partner-built Zoom plugin for Claude. Fast mode handles one short file and returns an immediate JSON response. Its current limits, which the runbook takes from the API spec, are a maximum file size of `100 MB` and a maximum duration of `2 hours`. Batch mode is the choice for many files, long recordings, or archive-style processing.